Diners text a restaurant's reservation bot, and Claude Haiku 5.5 books tables by calling a function. After one booking went through with half its details, the developer started copying every fix from Anthropic's troubleshooting advice for function calls that are absent or truncated.

Most of that advice targets other models. The bot uses strict tool use, meaning `strict: true` is set on the tool, which runs on the same grammar pipeline as structured outputs. The troubleshooting guidance for a strict tool call that is missing or cut off describes only models later than Claude 5.5. For example, Claude Haiku 5.5 and other Claude 5.5 and earlier models never return the stop reason `schema_enforcement_failed`.

One piece does carry over: run tools only when the stop reason is `tool_use`. The bot should check `stop_reason` first and book the table only when it has that value.